**What an added Claude Science project contains**

A project added to Claude from the standalone Claude Science app arrives with four kinds of content: its chats, its saved files, its project instructions and its project memory. Saved files include figures and PDFs, each with a record of how it was made where the app saved one. Organizations with HIPAA compliance enabled receive less. Their skills, Specialists and memories, project memory included, are left behind, and so is what their code printed, unless something that does come over repeats it.